Shortening the time per completed task in an application built on the Claude API can be requested in two ways. One is a plain-words request about latency. The other is a command followed by free text that names a path to examine, proposes a change, sets a target or poses a question. Both routes are treated alike: the user's words become the starting request and are acted on directly. The aim is a shorter wait that can be trusted, or a straight answer. The command, part of the claude-api skill, is `/claude-api latency-optimize`.